`/pre-meeting`, from Anthropic's Claude for Financial Advisors plugin, sets the timing of its request to save a portfolio in the analytics platform (for example BlackRock Advisor Center). Claude is told to ask as late as possible while still before the save, once the saved-portfolio listing and the security search are back. The request shares a message with any question still open, such as a proxy or exclusion for an unresolved position, and goes last so that a bare "yes" plainly answers it. Claude then ends the turn. If the question of which saved portfolio to use is open, its new-save option serves as the request.